**Q: How do I cap monthly spending on Claude's PR reviews?**

Go to **Organization settings > Usage** (https://claude.ai/admin-settings/usage) and configure the limit for the Claude Code Review service. That limit is the monthly spend cap for Code Review for Claude Code, the feature on Team and Enterprise plans that reviews GitHub pull requests.

Code Review usage is billed separately through usage credits and doesn't count against your plan's included usage. Reviews average $15–25 each, and the total depends on the review trigger: a repository set to After every push multiplies the cost by the number of pushes.